A `join_url` obtained through Zoom's REST API does not work as the payload for an SDK join. Joining from within the Zoom Meeting SDK instead takes an SDK signature together with the SDK's own join call. This distinction is stated in the routing guardrail of `build-zoom-meeting-sdk-app`, the Meeting SDK reference skill in the Zoom plugin for Claude found in Anthropic's knowledge-work-plugins repository.